**Q: I picked `modern` in the MCP Inspector and my older server won't connect at all. I assumed it would drop back to the old handshake. Is this broken?**

It is working as designed. The `modern` protocol era makes the MCP Inspector pin exactly protocol version `2026-07-28`, and it has no fallback. A server that is not modern therefore fails loudly instead of being connected the older way.

Falling back is what `auto` does: it probes `server/discover` first and uses `initialize` on any non-modern outcome. For a server that you know predates the 2026-07-28 revision, `legacy` connects with a plain `initialize` and no probe. Use `modern` when you want a server that doesn't speak `2026-07-28` to produce an obvious failure.